**Once the Claude API drops thinking blocks during a model switch, that reasoning is gone, isn't it? And I'd expect the drop to invalidate later blocks, since the history changed.**

Both assumptions are mistaken. The Claude API never changes your messages, so a block dropped for one request is still in the history you send next. A dropped block also doesn't count as a change to the conversation. Under preserved thinking, which ties each thinking block to the content before it, both models' blocks therefore stay valid across the switch.

For example, Claude Opus 5.5 can't read Claude Fable 5.1's blocks, yet Fable 5.1 reads them again when you switch back. A switch loses reasoning permanently only when your own code removes it.